**Q: I handle reporting for a brand that runs more than one store. Will Polar Analytics cope with that, or is it a single-store thing?**

Polar Analytics is not limited to a single store. Its Claude marketplace listing states that the plugin supports multi-store setups, and the same sentence says that it works with major e-commerce integrations. Both points are Polar's statements about its own product. For a sense of what it connects, the listing names Shopify, Meta, Google and Klaviyo, along with 45+ other data sources, all of which Polar Analytics brings into one unified semantic layer connected to Claude.